**Glossary of cost terms for a Claude API eval**

An eval runs a set of test cases through one or more variants (a model, prompt or configuration) and stores one results row per attempt. These terms decide whether its cost figures can be trusted.

**Token counts.** Four numbers per row, read from the `usage` block of the Claude API response: input, output, cache-read and cache-write tokens. Guessing tokens from string length is no substitute, since the error is large enough to make the more expensive variant look cheaper.

**Row cost.** The four counts multiplied by the prices of the model that served that row, cache rates included. One assumed flat rate for all rows is never acceptable.

**Judge cost.** The spend of an LLM judge, a model that scores another model's output. It lives in `judge_model` and `judge_usage`, apart from the variant's own tokens. Added into the variant's total, it would mask or shrink the gap between variants.

**Cache-read share.** The portion of a variant's tokens that were read from the prompt cache. A variant that runs warm reads from the cache, while one that runs cold does not, so some of their difference in cost and latency comes from the order in which they ran. When the shares differ materially, the comparison gets flagged.

**Episode total.** The summed tokens, cost and time for one full run of an agent on one case. On its own it cannot show whether the time went to the model or to a tool.

**Per-call breakdown.** Tokens, cost and timing recorded for each model call and each tool call within an episode. Agentic evals need it to separate a sluggish tool from a sluggish model.